**`POST /pages` and `PATCH /pages/{id}`**

`POST /pages` creates a page in the Notion API, and `PATCH /pages/{id}` updates one. The notion-api skill in anthropics/claude-tag-plugins gives their bodies, with `?` marking optional fields:

```
POST /pages         {parent, properties, children?, icon?, cover?}
PATCH /pages/{id}   {properties?, archived?, icon?, cover?}
```

On creation, a `data_source_id` as `parent` makes a row, and a `page_id` makes a sub-page. The `children` field holds at most 100 blocks. An update leaves alone any property that the body does not include.